**Glossary: From Plant Records to a Queryable Timebase Atlas Domain**

These terms appear in the Claude marketplace listing for the Timebase Atlas plugin (claude.com/marketplace/plugins/timebase-atlas).

**Timebase Atlas.** In the listing's words, "the knowledge model for industrial data." The listing presents it as a knowledge graph built from tags, rows and topics gathered across a plant, giving people and agents a model to reason over.

**Domain summary.** A structured account of a domain, produced by the domain-analyst component. The material that domain-analyst can work from includes a description, interview notes, documents, tag lists, equipment registers and exports.

**Instance.** An individual item that populates a domain. The listing's examples are equipment, sites and tags, together with the relationships between them.

**Instance map.** A `.map.json` definition. The map-instances component authors instance maps in order to fill a Timebase Atlas domain with its instances.

**Cypher.** The language in which the query-atlas component writes its queries when it answers questions about a compiled domain.

**`ExecuteCypherQuery`.** The name of what query-atlas uses to run the Cypher that it writes.

**Impact trace.** One kind of question that query-atlas covers, followed upstream or downstream. The component also answers what exists in a compiled domain and what is connected to what.

The terms show how the same plant information appears in different components. An equipment register or tag list is input for domain-analyst, equipment and tags are instances for map-instances, and their connections are a subject for query-atlas.